While tidying settings on a Friday, an admin for a live fitness-coaching app thinks of uploading a draft logo to see how it looks, trusting that a confirmation step will catch it. Gyms already link their organizations to the app, and Anthropic invoices the company for API usage.

No such step will appear. The app uses Linked billing, Claude Platform's OAuth feature in beta on the Claude API, and the company has invoiced billing, which means invoices from Anthropic and no prepaid credits. For these organizations, a change to a live app saves when the admin clicks **Save changes** in the Claude Console. Uploading or removing a logo also saves the change, without that click. Neither action is followed by a domain check, a confirmation, or an Anthropic review, even for a new homepage or redirect URI. The admin should upload only the final logo and reread edits before saving.